Input-token rate limits on the Claude API leave out prompt cache reads for most models. Tokens served from a cached prefix do not count toward the limit, with Haiku 3.5 as the documented exception. Keeping cache entries alive across gaps in traffic therefore has two benefits on the other models: it cuts cost, and it can raise effective throughput.